A Zoom WebSockets client needs an OAuth access token, and it needs to refresh that token ahead of expiry. Two inputs go into generating one: S2S credentials, meaning server-to-server credentials, and the account ID. Step 1 of the "WebSockets 5-Minute Preflight Runbook", part of the partner-built Zoom plugin for Claude in anthropics/knowledge-work-plugins, gives this guidance and identifies the endpoint to call as `https://zoom.us/oauth/token`.